**Keeping the suspect scope tied to records**

The suspect scope is the number a customer is told, so it should not grow on an assertion. Calling three work orders a clean traceability join when the data ties the heat to just one of them does exactly that. To prevent it, a work order named only in a nonconformance report's (NCR's) free text is marked "per NCR text, not a data join", a caveat repeated in every dependent conclusion. Only a record linking it to the lot, part or event, such as a receipt or a lot number on its row, makes it a data join under root-cause-capa, a skill in Anthropic's Claude for Manufacturing plugin.